**Q: Wording help, please. After a week of runs, `/memories` has draft1, draft2, draft-final and so on. What do I put in the prompt?**

Add a note that asks for upkeep and discourages new files. With the Claude API memory tool, `/memories` is the folder where Claude keeps files across conversations, and this text reinforces keeping it clean:

```text
Note: when editing your memory folder, always try to keep its content up-to-date, coherent and organized. You can rename or delete files that are no longer relevant. Do not create new files unless necessary.
```

The note sets the standard for the folder's content, permits renaming or deleting files that have stopped being relevant, and limits file creation. The tool description already tells Claude to stay organized, so the note is meant for cases like yours, where clutter appears anyway.